**Detecting where Claude's thinking ends and the answer begins**

*I track the previous delta type in a variable to spot the switch from reasoning to answer. Feels hacky. Does the Claude API TypeScript SDK announce new sections?*

It does. A streamed reply is made of content blocks, and each one opens with a `content_block_start` event. On that event, `event.content_block.type` says what kind of block follows: `"thinking"` for reasoning or `"text"` for the answer. That is the natural place to print a heading:

```typescript
for await (const event of stream) {
  if (event.type === "content_block_start") {
    if (event.content_block.type === "thinking") {
      console.log("\n-- reasoning --");
    } else if (event.content_block.type === "text") {
      console.log("\n-- answer --");
    }
  }
}
```

The `stream` comes from `client.messages.stream()`. The section's content follows in `content_block_delta` events, and your tracking variable can go.